**Chatting with a Claude Managed Agents session in the terminal, and what Ctrl+C does**

*I've created a session on my self-hosted server with the `ant` CLI. How do I talk to it? And I figure Ctrl+C kills the session, right?*

With the session's ID in `SESSION_ID`, attach your terminal:

```bash
ant beta:sessions connect "$SESSION_ID"
```

A chat view of the session opens, and you send messages from there. Ctrl+C doesn't end the session. It takes you out of the chat, and the session continues to run.

The `connect` command needs an interactive terminal. Where you don't have one, send your message with `ant beta:sessions:events send` and read the reply with `ant beta:sessions:events list`.